The Honeycomb plugin in the Claude plugin marketplace lists six skills: `beeline-migration`, `create-honeycomb-board`, `metrics-queries`, `observability-fundamentals`, `otel-genai-instrumentation` and `otel-instrumentation`. Between them they handle the move from Honeycomb Beelines to OpenTelemetry, the creation of boards (dashboards), queries on metrics datasets, the first principles of observability, and OpenTelemetry instrumentation for both GenAI applications and applications in general.